Two freelance growth consultants share an office, and both have hooked Claude up to their clients' experimentation accounts. One of them notices that her colleague seems to have more tools on offer than she does. She asks whether her setup went wrong.

It may be working as designed. The Statsig connector for Claude uses the Statsig project access that the user authorized, and its available tools depend on that user's access and on the project's configuration. Two people with different access, or with differently configured projects, can therefore end up with different tools.

The choice is made at connection time. When connecting, a user signs in to Statsig and then selects the project and the access level to authorize. She can compare the project and access level she picked with the ones her colleague picked.